Owen handles IT for a small veterinary chain and has never issued a certificate by hand. The long list of certificate extensions for connecting Claude to the clinic's scheduling server worries him.

He can skip that list. MCP Tunnels, the private beta that connects Claude to private-network MCP servers, includes a setup binary whose `setup init` and `setup renew-cert` commands generate compliant certificates automatically. It produces an ECDSA P-256 certificate authority (CA) valid for 5 years, and an RSA 4096-bit server certificate with a wildcard SAN (subject alternative name) valid for 90 days.

The manual requirements apply when an organization issues certificates through its own PKI (public key infrastructure). Owen's remaining chore is renewing the server certificate before it expires, which on Docker Compose is:

```shell
docker compose run --rm setup renew-cert --output=dir:/data
```